Phase 1 of the Risk Assessment and Assumption Analysis skill in Anthropic's Bio-Research plugin is called Extract Project Assumptions and is allotted 10-15 minutes. Claude is told to collect three things. The project summary from Skill 1 covers the biological question, the technical approach and what is novel. The project horizon covers the expected duration in months or years and the user's role, such as graduate student, postdoc, PI or startup founder. The initial risk sense covers what keeps the user up at night and which assumption is scariest.